A logistics company runs one PHP backend that summarizes shipping disputes with Claude. Its business units buy cloud services from different vendors, and the developer expects to hand-write an HTTP wrapper for each one. That work is unnecessary, because the Anthropic PHP SDK ships a dedicated client class for every supported cloud platform:

| Platform | Class |
|---|---|
| Claude Models on Google Cloud (Google managed) | `Anthropic\Vertex\Client` |
| Claude Models on Google Cloud (Anthropic managed), beta | `Anthropic\GoogleCloud\Client` |
| Amazon Bedrock (`bedrock-mantle`) | `Anthropic\Bedrock\MantleClient` |
| Amazon Bedrock (`bedrock-runtime`, the `InvokeModel` API) | `Anthropic\Bedrock\Client` |
| Claude Platform on AWS, beta | `Anthropic\Aws\Client` |
| Microsoft Foundry | `Anthropic\Foundry\Client` |

The developer picks the class that matches each unit's platform. Google Cloud and Amazon Bedrock each have two classes, so knowing the vendor's name does not settle the choice. The specific offering does.